**How to mount a file at a predictable location in Claude Managed Agents (Python)**

A Claude Managed Agents session (beta) runs its agent in a sandbox. These steps use the Python SDK with the Claude API to place an uploaded file where the agent can find it. They assume that `client`, `agent` and `environment` already exist.

1. Upload the file through the Files API.
2. Add a file entry to `resources` when creating the session.
3. Set `mount_path`, the field that chooses the file's location.

```python
from pathlib import Path

file = client.files.upload(file=Path("main.py"))

session = client.beta.sessions.create(
    agent=agent.id,
    environment_id=environment.id,
    resources=[
        {
            "type": "file",
            "file_id": file.id,
            "mount_path": "/src/main.py",
        },
    ],
)
```

Write the value as an absolute path, with a leading `/`. The leading slash does not refer to the root of the sandbox's file system, though. Every `mount_path` is resolved beneath the session's uploads directory, `/mnt/session/uploads/`, so this file lands at `/mnt/session/uploads/src/main.py`. In the same way, `/data.csv` becomes `/mnt/session/uploads/data.csv`.

You don't need to prepare the `src` folder first. Parent directories in the path are created automatically when the file is mounted.

The field is optional. An entry with only `type` and `file_id` puts the file at `/mnt/session/uploads/<file_id>`, where the last segment is the file's ID. If you skip the path, make sure that the uploaded file has a descriptive name so the agent can identify it.

When porting this code, adjust the field's spelling. Python uses `mount_path`, the Java and PHP SDKs use `mountPath`, and the C# and Go SDKs use `MountPath`. The path rules are the same under each spelling.